**`repositories` and `read_only_repositories` can't overlap**

`repositories` holds a Claude Tag Bundle's write access entries and `read_only_repositories` holds its read-only entries. Three overlap rules govern updates in the Claude Tag API (beta, Claude Enterprise organizations only):

- The write access list can't contain `owner/*` along with a repository of that owner.
- The read-only list can't name a repository that the same request's write access list covers.
- With only one list sent, an added entry can't cover a repository that the Bundle holds in the other list.

Moving a repository therefore means sending both lists.